**`kubectl api-versions` and the recovery choice on GKE 1.37.2-gke.1325000**

`kubectl api-versions`, filtered for Agent Sandbox, determines how to recover a self-hosted Claude Managed Agents cluster that reached GKE 1.37.2-gke.1325000 before the move from `v1alpha1` to `v1beta1` was finished.

```bash
kubectl api-versions | grep agents.x-k8s.io
```

If both versions appear, fix the stored versions, which means recording `v1beta1` as the only stored version of each Agent Sandbox resource type. If only `v1beta1` appears, reinstall the sandbox chart for each environment whose install still uses `v1alpha1`, and update the owner references for the other environments. Check the migration afterward.